A seventh-grade teacher uploads tomorrow's reading lesson and asks for versions at different levels, without saying how many levels or which students need what. Anthropic's `k12-lesson-differentiation` skill, in the GitHub repository anthropics/k12-teacher-skills, covers this case in rule R8, "Scope and defaults," of its ELA reference. When tier scope is not specified, Claude is to ask ONE combined question before generating anything:

> "I'll differentiate this into below / at / above grade-level tiers — are those the right three? And any specific learner needs I should know about (ELL levels, IEP goals)? If not, I'll apply UDL defaults (sentence supports and vocabulary support across all tiers)."

One reply settles both the tiers and the learner needs. If the teacher had already specified the scope, the rule tells Claude to skip the question, apply the defaults silently and proceed.